**Several tool calls in one response**

A Claude Messages API response may contain multiple tool calls when they come from a Claude-written script, since such a script is able to run tools in parallel. Executing those calls remains your application's job, and what you return is delivered to the script in its container instead of being read by Claude. The signal that a script is waiting on tools is a `stop_reason` of `"tool_use"`. This is how tool execution works under programmatic tool calling, where the code execution tool runs the script.